**Glossary: terms from Thomson Reuters' work with Claude**

The entries reflect how Thomson Reuters and its CTO, Joel Hron, used each term in an Anthropic article of July 8, 2026.

**Deep research in legal.** This project was the first proof point of the partnership between Thomson Reuters and Anthropic, and both companies worked on it together. Thomson Reuters was among Anthropic's earliest enterprise customers. Hron said the choice rested on Anthropic's approach to building enterprise AI (its transparency, safety and responsible AI development) and was not settled by a benchmark.

**DORA.** The abbreviation stands for DevOps Research and Assessment. Hron tracks these engineering measures alongside time from idea to production, even though he warns against leaning too hard on return figures.

**Fiduciary-Grade AI™.** Thomson Reuters uses this name for its approach to professional AI. It has three ingredients: grounding in authoritative content, shaping by deep domain expertise and direct embedding in professional workflows. The intended result is transparent, verifiable, defensible output when stakes are high.

**Return on investment (ROI).** On this subject Hron is a contrarian: "If you try to optimize too much for the rate of return calculation, you miss the forest for the trees." In his ordering, teams should feel the cultural and mindset shift before they tune for cost per task.

**T-shaped.** Hron uses the phrase "more T-shaped" for people beyond engineering whom AI enables to reach across product, design and finance. It extends a pattern he sees in his own engineers, for whom "the act of writing lines of code is no longer the job" and systems thinking, judgment and taste matter most.